**`YUVRawDataI420`**

`YUVRawDataI420` is the frame object that the Zoom Video SDK passes to `onRawDataFrameReceived` when a Windows app uses the Raw Data Pipe. `GetStreamWidth()` and `GetStreamHeight()` give its dimensions, and `GetYBuffer()`, `GetUBuffer()` and `GetVBuffer()` give its three planes. The app itself must then convert YUV to RGB and render to the window, with GDI, DirectX or OpenGL as examples named by the partner-built Zoom plugin in Anthropic's knowledge-work-plugins repository.

```cpp
void onRawDataFrameReceived(YUVRawDataI420* data) override {
    if (!data) return;

    int width = data->GetStreamWidth();
    int height = data->GetStreamHeight();

    char* yBuffer = data->GetYBuffer();
    char* uBuffer = data->GetUBuffer();
    char* vBuffer = data->GetVBuffer();
}
```